Typing a mail password into a command would leave it in the shell history, and the administrator of a weather-dashboard product also worries about wiping the other stored keys. She runs self-hosted Claude Managed Agents on Kubernetes, where the SMTP password goes into the `cma-server-keys` Secret.

She runs this command alone, types the password, and presses Enter, which keeps it out of history:

```bash
IFS= read -rs SMTP_PASSWORD
```

Next comes a merge patch that leaves the Secret's other keys in place:

```bash
[ -n "$SMTP_PASSWORD" ] && printf '{"data":{"CMA_MAIL__PASSWORD":"%s"}}' "$(printf %s "$SMTP_PASSWORD" | base64 | tr -d '\n')" \
  | kubectl -n cma-server patch secret cma-server-keys --type merge --patch-file /dev/stdin
unset SMTP_PASSWORD
```

Success prints `patched`. Names can differ by deployment: when `server.secretName` is set, that name replaces `cma-server-keys`, and a values file with `earlierNames: true` uses the earlier object and command names.